**Two companies using Claude in one shared Slack channel**

Suppose your company and a partner both use Claude and share a channel through Slack Connect. Changing your admin settings has no effect on whether the partner's Claude responds, and nothing the partner configures decides whether yours does, because each company's settings govern only its own Claude. Your Claude also won't respond to what the partner's Claude posts. That is how Claude Tag treats messages from the other company's Claude in Slack Connect channels.